No address is vetted by the SDK when a freshly built browser agent runs without further setup. That holds for the browser toolset, a beta feature of Anthropic's Python and TypeScript SDKs in which your driver operates the browser for Claude. A throwaway browser is the only case where running that way is left open; for any other browser, the check has to exist before the first run. The thing to write is a URL policy.